A QA engineer is scripting repeated tests and needs to open a new conversation with an agent from the shell, then keep its identifier for the commands that follow. With the preview `ant` CLI, as used in the Code with Claude workshop "Agents that remember," a Claude Managed Agents session is created with `ant beta:sessions create`. It takes the agent, the environment and a title; `--format json` returns JSON, and `jq -r .id` pulls out the session ID:

```bash
SES_A=$(ant beta:sessions create --agent "$AGENT" --environment-id "$ENV" \
  --title "Write test (no memory)" --format json | jq -r .id)
```

In the workshop, `$AGENT` and `$ENV` come from sourcing `.bootstrap-vars`. She can now pass `$SES_A` to later commands through `--session-id`.